**Lightfield in the Claude Marketplace**

Lightfield is a CRM, or customer relationship management system, with a plugin listing in the Claude marketplace. The listing introduces the product in one line, calling it a "CRM that remembers everything and works for you." That wording is the listing's own description of Lightfield.

The plugin connects a user's Lightfield CRM to Claude, so that the CRM can be accessed and managed directly from a conversation. Natural language is the means of control: the user states in ordinary words what should be found or changed.

Three operations are named in the listing, which are searching, creating and updating. They apply to six kinds of CRM data:

- accounts
- contacts
- opportunities
- notes
- tasks
- lists

Because creating and updating appear alongside searching, the plugin covers changes to the CRM as well as retrieval from it.

The listing also describes the day-to-day activities that the plugin supports. A user can look up records and filter them by any field. Deals can be tracked as they move through the user's pipeline, the series of stages that a deal passes through. Managing the workspace is included too. All four of these activities, according to the listing, take place "without leaving the conversation," which means that the user stays in Claude while working with Lightfield data.